"These entries are blank, so why pay to store them?" asks the engineer trimming a podcast show-notes generator's database. Her export step discards every content block that has no text. The app calls Claude Fable 5.2 on the Claude API, and many discarded entries are `thinking` blocks whose `thinking` text is empty.

Empty text is the default for these blocks. The reasoning is carried by the block's `signature`, so a block that looks blank still holds it. On models with preserved thinking, Claude Fable 5.2 among them, a serializer that skips such blocks counts as filtering thinking blocks, one of the patterns an audit looks for. It matters because the kept blocks must be a contiguous window of the original sequence, and one removed from the middle fails the block after the gap. The export should store these blocks, signature included, and replay them verbatim.